**So the process mining in Tessera AI just gives me a report on where things go wrong, right?**

Not according to Tessera. Its Claude Marketplace listing says Tessera AI uses agentic process mining, which is process analysis carried out by AI agents, and that it does two things: it shows where business processes break, and it proposes the redesign. The listing draws the contrast directly, saying the feature "proposes the redesign, not just a report." Tessera files this capability under the heading "Know what to change." The claim that it goes beyond reporting is Tessera's own description of the product, which is powered by Claude.